A legal-research startup runs a Model Context Protocol (MCP) server that asks the client to run generations. The lead developer cares more about capable answers than about low cost, but the client is the side that picks the model. She wants a way to state her wishes in the request.

In MCP Sampling, the `params` of a `sampling/createMessage` request can carry a `modelPreferences` object. It holds `hints`, an array of objects with a model `name`, and three numeric fields: `costPriority`, `intelligencePriority` and `speedPriority`.

```json
{
  "hints": [{ "name": "claude-3-sonnet" }],
  "costPriority": 0.3,
  "intelligencePriority": 0.8,
  "speedPriority": 0.5
}
```

This example gives intelligence the highest number and cost the lowest. The client still keeps control over model selection. Sampling is deprecated as of protocol version `2026-07-28`, and existing implementations SHOULD migrate to integrating directly with LLM provider APIs.